Nightly, an agent at a wholesale bakery tidies up order spreadsheets. The developer sees no reason for the place where it runs to have broad network reach, and the company's infrastructure is already written in Terraform. What fits is a Claude Managed Agents cloud environment with limited networking, declared through the Anthropic Terraform provider's `anthropic_beta_environment` resource:

```hcl
resource "anthropic_beta_environment" "dev" {
  name   = "my-dev-env"
  config = { cloud = { networking = { limited = {} } } }
}
```

The nesting follows the provider's type-keyed style: `cloud` is the kind of environment and `limited` is the kind of networking. Three optional arguments exist for jobs that require more: `allowed_hosts`, `allow_package_managers` and `allow_mcp_servers`. Each is added only if the job needs it, and the spreadsheet job needs none. Because the provider is in beta, breaking changes are expected between versions.